**Which release reliably ties results to messages**

To count on each result pointing back to the message it answered, run TypeScript Agent SDK v0.3.265 or newer and give your messages a `uuid`. Coverage grew in steps. Results carried no echo at all until v0.3.216, and error results stayed without one until v0.3.246. Until v0.3.265, a turn begun by a regular, non-synthetic message still produced an unmarked success result in two cases: it made no API request, or it finished on a deferred tool call. The field Claude Code fills on `SDKResultMessage` is `user_message_uuid`.